**I'm new to this. If I ask Claude something about a long contract in Word, how do I know where it got the answer?**

Claude for Word, the Word add-in for Pro, Max, Team, and Enterprise plans, attaches clickable citations to its answers. Clicking one takes you directly to the section that Claude is referring to, so you can read the wording yourself.

You can ask about specific sections, clauses, or defined terms in the document you have open. Typical questions are "What's the liability cap and is it mutual?", "Summarize the key commercial terms in this agreement", and "What assumptions drive the revenue forecast in section 3?" For the liability question, you would follow the citation to the clause and compare it with Claude's answer.